**Sorting the search hits for an output-format keyword**

While upgrading a Python project that calls the Claude API, a search may turn up two shapes of the same argument. Look at the value being passed. A model class handed to a helper method is still accepted by the `anthropic` Python SDK 1.x and stays as it was in 0.x. A dict breaks wherever it appears, on a helper or elsewhere, and has to be wrapped one level deeper in `output_config`.

```python
# leave alone (helper, model class)
output_format=Model

# rewrite (raw dict, any method)
output_format={...}   # becomes:
output_config={"format": {...}}
```